An `application` user profile is the Claude Platform profile type for end customers who use your product. It is what `POST /v1/user_profiles` creates when the request has no `access_type`. All fields of that request are optional, so the smallest valid body is an empty JSON object:

```json
{}
```

Neither creating the profile nor using it on later Claude API requests calls for information that identifies the end customer.